A wrong `ANTHROPIC_IDENTITY_TOKEN_FILE` value produces a file-not-found error on the first request. The variable holds the path to the identity provider's JWT, for example `/var/run/secrets/anthropic.com/token`, and the Anthropic SDK opens that file lazily, at the time of the Workload Identity Federation exchange. Confirm that the projected-token volume is mounted and that the path in the variable matches the file's location.